**Q: I assumed a task budget was just a hidden cutoff that Claude knows nothing about. Have I got that right?**

No, it isn't hidden. A task budget in the Claude API is a budget that the model sees and paces itself to. Two conditions apply: the feature uses a beta header, and it has a list of supported models, so verify that the Claude model you call is on that list. Before choosing a size for the budget, read what it counts, and before relying on it, read what happens when it runs out. Both answers, together with the header and the supported models, are at `https://platform.claude.com/docs/en/build-with-claude/task-budgets.md`.